While debugging a sandboxed client that talks to a host with an underscore in its name, a network engineer notices that the certificate it receives names something other than what the client requested.

Under `network.tlsTerminate`, Anthropic Sandbox Runtime (srt) decrypts tunnels and mints a leaf certificate for each. Normally the certificate is for the server name in the client's ClientHello. srt uses the CONNECT target instead in three cases: when there is no server name, when the name is not a plain DNS name, and always with `requireHostMatch`. A plain DNS name has letters, digits and inner hyphens in dot-separated labels, with no trailing dot, so an underscore disqualifies it. With `requireHostMatch` on, requests whose server name does not match the target, or is not plain, are answered `421`.